**`claude_security_scan_project_asset_added`**

`claude_security_scan_project_asset_added` (object `ClaudeSecurityScanProjectAssetAdded`) is the Claude Compliance API activity recording that a repository was added to a Claude Security scan project. `GET /v1/compliance/activities` returns it with `actor`, `asset_id` (the asset ID of the repository), `scan_project_id` (the project that received the repository) and `workspace_id`. The excerpt below omits `actor` and most optional fields:

```json
{
  "type": "claude_security_scan_project_asset_added",
  "asset_id": "asst_...",
  "scan_project_id": "spj_...",
  "workspace_id": "wrkspc_..."
}
```